**Since the sandbox only ever sees a placeholder, the permissions on the real key don't matter much, right?**

They matter a lot. In Claude Managed Agents (beta), a vault is the credential store, and an `environment_variable` credential's secret is substituted into outbound requests at egress, so the sandbox holds only an opaque placeholder. That hides the key's value. It does not reduce what the key can do: the agent can do anything the key allows. If the agent behaves unexpectedly, a key with broader permissions than the task needs increases the blast radius, meaning the amount of damage that is possible. Scope the key minimally. For a job that only reads pages from a service, store a key limited to reading if the service offers one.